Adding targeted text editing by Claude to an application takes two things from a developer: including the tool in the API request, and writing the handling for the tool use responses that come back. As of March 13, 2025, when Anthropic introduced it, this could be done on three platforms, namely the Anthropic API, Amazon Bedrock and Google Cloud's Vertex AI. The tool to include is called:

```
text_editor
```